**Contents of the second egress change in `values.yaml`**

The second egress policy change for a running Helm install of a Claude Enterprise MCP tunnel touches two keys in `values.yaml`. `networkPolicy.egress.anthropic` receives the forward proxy's IP ranges and port. `networkPolicy.egress.mcpServers` loses its temporary forward proxy entry, while all other entries stay. Because the change closes the pods' direct route to Anthropic, hold it until every pod has been shown to use the forward proxy. It applies when the proxy was earlier added under `mcpServers`.